Switching from SDK code to a hand-written cURL call adds one job after `ant auth login`: attaching the token yourself. Every cURL request to the Claude API needs `-H "Authorization: Bearer $(ant auth print-credentials --access-token)"`. The SDK version needed no such header, since a client built with no arguments (in Java, with `fromEnv()`) finds the CLI sign-in token, as the `ant` CLI does. That lookup is skipped when `ANTHROPIC_API_KEY` is set, because the SDK and CLI use the variable.